The founder of a landscaping scheduling app owns the company's Claude Enterprise (claude.ai) organization. A crew planner's phone has been stolen, and nobody ever created an Admin API key, so there is nothing to script against.

No key is needed for this. An owner can open the Members page of claude.ai organization settings (https://claude.ai/admin-settings) and use the **Sign out everywhere** action on the planner. It matches the Claude Admin API's beta endpoint `POST /v1/organizations/users/{user_id}/sign_out`: it ends the same sessions, trusted devices and OAuth tokens, and removes the same push-notification registrations.

The action is unavailable for an owner's own account. Had the stolen phone been the founder's, she would sign out her own sessions from her account settings in claude.ai.